`minimum`, `maximum`, `multipleOf`, `minLength` and `maxLength` are unsupported keywords in schemas for Claude API structured outputs, so numeric ranges and string lengths cannot be expressed there. The Python and TypeScript SDKs compensate when the schema comes from a Pydantic model or a Zod schema: they remove these constraints from what they send to the API and validate them client-side. A raw schema placed in `output_config` gets no such handling and is sent unchanged.